`run_tools()` is a Python helper from the Claude Academy course on Claude with Amazon Bedrock. It takes the parts of Claude's response, processes every tool use request among them, and returns a properly formatted tool result part for each one. Every result holds the matching tool use ID, the tool's output and a success or error status. Here `parts` is the list of parts from Claude's response, and the helper's return value goes straight into a user message:

```python
add_user_message(messages, run_tools(parts))
```